Beta is the status on every platform where an Anthropic SDK's helper can run Claude's tool calls automatically. That holds on Microsoft Foundry, on Claude Models on Google Cloud whether Google managed or Anthropic managed, on Claude Platform on AWS, on Amazon Bedrock including bedrock-runtime, and on the Claude API. Code written in Ruby, PHP, Java, Go, C#, TypeScript, or Python can use the feature, which is called the tool runner.